**Q: I keep seeing "policy key" and "admin source" in Claude Code managed settings discussions. Is the Windows registry an admin source?**

Only half of it. An admin source is one of the top three managed sources: remote settings, MDM or OS-level policy (the macOS plist or the HKLM registry key), and managed settings files. HKLM therefore counts. HKCU doesn't, because the user can write to it.

A policy key is any settings key other than two control keys, `wslInheritsWindowsSettings` and `managedSourcesBehavior`. In this example, `cleanupPeriodDays` is a policy key and `managedSourcesBehavior` isn't:

```json
{
  "managedSourcesBehavior": "first-wins",
  "cleanupPeriodDays": 7
}
```

The distinction matters for selection: under `"first-wins"`, Claude Code first checks the highest-ranked source that delivers a policy key.